**Q: If the Zoom API returns a 404 with "Meeting not found.", that just means I typed the meeting ID wrong, right?**

Not necessarily. A bad ID is one of four causes listed in the REST API common-errors reference of the partner-built Zoom plugin for Claude. The response looks like this:

```json
{
  "code": 300,
  "message": "Meeting not found."
}
```

The reference says it can happen when:

- the meeting was deleted
- the meeting expired, which occurs 30 days after its last use
- the meetingId is invalid
- the meeting's UUID was encoded wrongly

A correctly copied ID can therefore still produce code 300 if the meeting was removed or has gone unused for 30 days. If you are addressing the meeting by UUID, check the encoding too.